Each side of a labeled eval set for a Claude-based classifier answers a different question. Picture an app that detects refund requests in customer emails. On the negative side, the emails with no refund request, the eval reports how often the app correctly left them alone, which is specificity. On the positive side it reports how trustworthy the app's flags were and how many real requests it found, which are precision and recall.